An empty list of similar trademarks can come from a triage in which no database was ever queried. In that situation a full search is required before adoption, and the output must name the databases that still need to be hit. The rule comes from the next-steps instructions of `/ip-legal:clearance`, the trademark first-pass skill in the IP Counsel (ip-legal) plugin of Anthropic's claude-for-legal GitHub repository.